User profile ID checks on Claude Models on Google Cloud (Google managed) and Amazon Bedrock catch malformed IDs and return a `400` for them (on Amazon Bedrock, for the requests that can carry an ID). What they don't provide is confirmation of a match. A request can succeed without establishing that the ID, which attributes the Claude request to an end customer, belongs to any user profile of yours.